**SSH remote sessions and Python-based desktop extensions: added downloads**

SSH remote sessions and Python-based desktop extensions are optional features of Claude Desktop on third-party (3P), and each adds a connection to Anthropic when turned on. SSH remote sessions download the remote-session components from `downloads.claude.ai`. For Python-based desktop extensions, the app can request programs that the extensions need, such as the `uv` package manager, from the same host. Those extension requests are not made when `disableAutoUpdates` is `true`.